**If you need this, type that: five situations with the `ant` CLI**

Each entry pairs a need with the matching feature of `ant`, the terminal tool for the Claude API.

**If you want one exact release rather than the result of the plain install command,** append a version to the curl install script. Versions are listed on the GitHub releases page at github.com/anthropics/anthropic-cli/releases.

```bash
curl -fsSL https://platform.claude.com/install/ant.sh | sh -s 2.24.0
```

**If you would sooner compile it yourself,** make sure your Go toolchain is 1.26.11 or newer, then run:

```bash
go install github.com/anthropics/anthropic-cli/v2/cmd/ant@latest
```

Go puts the result in `$(go env GOPATH)/bin`. When your `PATH` lacks that directory, add it with `export PATH="$PATH:$(go env GOPATH)/bin"`.

**If the browser sign-in of `ant auth login` does not suit the machine or your preference,** authenticate differently. Workload Identity Federation and an API key are among the options, as are Google Cloud credentials for Claude Models on Google Cloud (Anthropic managed).

**If a string field in your request should contain a file's text,** point to the file with an `@path` reference. `ant` inlines the contents into that field, so there is nothing to paste.

**If you work in PowerShell and want completion,** use the shell name `pwsh` and keep the single quotes around `@completion`. The first command loads the script, and the second makes it last across sessions:

```powershell
ant '@completion' pwsh | Out-String | Invoke-Expression
ant '@completion' pwsh >> $PROFILE
```